Every reply from a software marketplace's email assistant ends with a pile of links. The developer wants a footnote marker right after each supported statement and is considering splitting sentences with regular expressions.

With `search_result` blocks and citations enabled, the Claude Messages API response is already divided. In an example with `claude-opus-5-6` and two results, "Product Overview" and "Pricing Plans", the reply has four text blocks:

1. An uncited lead-in ending in "**What it does:** ".
2. The product description, with a `citations` array whose `source` is `https://docs.company.com/overview` and whose `title` is "Product Overview".
3. The uncited text "**Available plans:** ".
4. The plan details, with their own `citations` array naming `https://docs.company.com/pricing` and "Pricing Plans".

The email code joins the blocks in order and adds a marker after each block that has citations. A prompt that asks for only JSON might yield few or no citations.